**We only want a couple of departments using Claude Cowork at first. Can I just flip it on and limit it later?**

On Claude Enterprise, group-level control comes from custom roles: create custom roles that include the Claude Cowork capability and assign them to the groups that should have it. Flipping it on first works against you, because users on a built-in role get Claude Cowork whenever it is on org-wide. Anyone not yet moved to a custom role would have it immediately. If Claude Cowork is currently off for your organization, leave it off until users have been migrated to custom roles.